Claude Mythos Preview (`claude-mythos-preview`) shares its text editor tool overhead with Claude 4.7 and later models. When a Messages API request to this model includes `text_editor_20250728`, the tool version that lets the model view and edit files, 974 input tokens are needed in addition to the base tokens. The lower figure of 745 tokens is for Claude 4.6 and earlier models and does not apply here.